Kenji builds telephony tooling for a clinic network. He is asked to adjust how a waiting line gets interrupted, to try a menu-driven version for a month, and to remove that menu if the trial is dropped. He is unsure whether one endpoint does all of it.

The Zoom Contact Center API splits the job over two paths. A queue's interrupt settings are updated with PATCH on `interrupt`, while the menu-based interrupt lives on `interrupt_menu`:

```
PATCH  /contact_center/queues/{queueId}/interrupt       updateQueueInterrupts
POST   /contact_center/queues/{queueId}/interrupt_menu  assignQueueMenuBasedInterrupt
DELETE /contact_center/queues/{queueId}/interrupt_menu  deleteQueueInterruptMenu
```

Kenji changes the settings with `updateQueueInterrupts` and starts the trial by assigning the menu with POST. If the trial ends, DELETE removes the queue's interrupt menu configuration. These three operations appear under the Queues tag in the Contact Center reference of the Zoom plugin in anthropics/knowledge-work-plugins.